**Q: What has Anthropic actually seen change when its own people get good at using AI?**

Anthropic's term for this is AI fluency, and it reported three changes in its August 20, 2026 post on Claude Academy. When employees become AI fluent, the company says it sees them forming teams flexibly around real problems, taking on projects with expanded scope, and learning from company experts at scale. These are Anthropic's own observations about its workforce. The post sums up the company's view this way: "For Anthropic, AI fluency is the foundation required to have impact."